**A 400 error when overriding the model for one session**

When creating a Claude Managed Agents session fails with a 400 and the request overrides the agent's `model`, one cause to check is the pairing of model and effort level. Requesting a level that the model named in `id` lacks is rejected with that status. Pick a level the model supports, or drop the field to run at the model's default. The field in question is `effort` in the override's `model` object.